Starting a wedding-toast drafting site, a developer finds two Python snippets that both deliver Claude's answer piece by piece and cannot tell which to copy.

The Anthropic Python SDK offers both on purpose. `client.messages.stream()` is the recommended helper: it accumulates state as the response arrives and exposes `text_stream` and `get_final_message()`. The low-level route is `client.messages.create()` with `stream=True`, which hands over raw events, uses less memory, and does not assemble a final message.

A toast site shows text live and keeps the finished draft, so the helper fits:

```python
with client.messages.stream(
    model="claude-opus-5-6",
    max_tokens=64000,
    messages=[{"role": "user", "content": "Draft a toast for my sister"}]
) as stream:
    for text in stream.text_stream:
        print(text, end="", flush=True)
    message = stream.get_final_message()
```

Choose `messages.create(..., stream=True)` when the raw event iterator is all that the code needs and lower memory use is the goal.